**Briefing: Reported Results of AES's Claude-Powered Safety Audits**

*Subject.* AES, a global energy company, automates its internal safety audits with Claude running on Google Cloud. Anthropic's case study of the deployment classifies AES as a large company in North America, lists the product as the Claude Platform, and names Google as the partner. It does not name the Claude model version that AES used.

*Headline figures.* Anthropic's case study reports three results from using Claude through Google Cloud. Audit accuracy increased by 10-20%, audit results were generated 96% faster, and audit costs were reduced by 99%.

*Time.* Audit reports that took two weeks to complete can be generated in about an hour. The case study calls this a 99% reduction in audit time, a figure it gives in addition to its headline claim of 96% faster generation of audit results. It says the time saved allows AES to conduct more frequent and more thorough safety checks across its expanding renewable energy assets.

*Quality.* According to the case study, the greater speed has not compromised quality. Dr. Marwan Sherri, Data Scientist at AES, credited the 10-20% accuracy gain to the way the AI agents in the auditing system attend to detail. In his words, "These agents can't make mistakes due to their focus on details." That statement is Sherri's own assessment of the AES system. The case study connects the improved accuracy to safety, a core value at AES, and to reliable protection for the company's employees and assets.